**`async_launched` and `completed` in the Claude Agent SDK**

These are two `status` values in the result of the Agent tool, the tool through which Claude invokes subagents. `status: "async_launched"` reflects the default: a subagent spawned by your main agent runs in the background, and its report shows up in a later turn. `status: "completed"` comes back when Claude waited for the subagent. Claude does so when its next action depends on the report, and in that case the call blocks until it returns.